`get_custom_budget(user_id)` is a mock tool in the Claude Cookbook's Programmatic Tool Calling (PTC) example of November 24, 2025, which ran on the Claude API with `claude-sonnet-4-6`. It checks whether an employee has a custom travel budget exception, and it can only be called once expense analysis has identified who exceeded the standard $5,000 budget. Traditional tool calling needs multiple round trips to get there: fetch team members, fetch each person's expenses, identify those over budget, then check custom budgets one by one. With PTC, Claude's code orchestrates that workflow in the code execution environment.